**The 24-hour deadline of a Message Batch**

Twenty-four hours after it is created, a batch in the Claude Message Batches API expires and its processing ends. An application does not need to compute this deadline, because the `MessageBatch` object states both ends of the window as RFC 3339 datetime strings. The starting point, the moment of creation, is in `created_at`. The expiry time, 24 hours later, is in `expires_at`.